**I killed a `claude -p` run with SIGTERM halfway through a task. I figured resuming the session would pick up where it left off, but it didn't. Can it?**

By default it won't. When you resume a session that was stopped with SIGTERM, Claude Code leaves the interrupted turn as it is, and the conversation is driven by the next prompt you send.

To have Claude Code continue the interrupted turn when the session resumes, set the environment variable `CLAUDE_CODE_RESUME_INTERRUPTED_TURN=1`. If you'd rather the turn be ended in the first place, send SIGINT or call the Agent SDK's `interrupt()` before stopping the process.